Samir supervises a small marketing group and is meeting one of his writers tomorrow to talk about her development. He wants to arrive knowing what colleagues have said, what she is aiming for and what came up in earlier check-ins, and he would like to prepare in Claude.

Four tools in the Lattice plugin for Claude have names that match those subjects:

- `find-feedback`
- `list-goals-for-employees`
- `list-grow-competencies-for-employees`
- `find-one-on-ones`

In order, the names refer to feedback, goals, grow competencies and one-on-ones. The Claude marketplace listing shows them by name only, among 20 tools in all. Samir's task fits a use that the listing describes: it says Lattice MCP, which connects context such as meetings, feedback, goals and updates into Claude, lets managers prepare for people conversations without leaving the conversation.